During an escape-room hint chat on Claude Sonnet 5.5, the app slips in new operator instructions each time players enter another room, and it sometimes adjusts how hard the model works for one turn. The developer's code resends declined turns to Claude Sonnet 5 with the whole history intact.

Claude Sonnet 5 supports neither technique. It doesn't accept `system` messages inside `messages`, and it lacks per-message effort, where a message in the conversation sets the effort. Because the fallback model validates a retry like any request, the retry code must leave both kinds of message out. It must also send no fallback credit token, so this retry doesn't redeem fallback credit.

The filtering should act on a copy made for the retry. The omitted `system` messages stay in the app's stored conversation history.